The `/demand-received` skill in the litigation-legal plugin of Anthropic's claude-for-legal repository has Claude record how a demand letter arrived: certified, email, or courier. The stated reason is that delivery matters for deadline calculation. The skill also has Claude classify the demand by type, choosing among payment, breach/cure, C&D (cease-and-desist), preservation, settlement, and other. Both fields are captured while the letter is first being read.